**`ANTHROPIC_BASE_URL` for the commerce-agents SDK runtimes**

`ANTHROPIC_BASE_URL` is the required variable for routing the Agent SDK runtimes of Anthropic's commerce-agents repository through an in-house gateway. Requests authenticate with either `ANTHROPIC_AUTH_TOKEN` or `ANTHROPIC_API_KEY`. Model ids on this target are first-party ids, and `ANTHROPIC_CUSTOM_HEADERS` is available as an optional setting. All of these reach the Claude Code CLI through its environment.

```python
from shopping_agent_sdk import make_options

options, toolset = make_options()
options.env.update({
    "ANTHROPIC_BASE_URL": "https://llm-gateway.internal.example",
    "ANTHROPIC_AUTH_TOKEN": "your-token",
})
```